**Q: Once I set a `/goal` in Claude Code, I assume it loops forever unless I kill it?**

No. A goal, meaning the completion condition you set with `/goal`, clears automatically in three situations. The first is success: the model that evaluates the condition after each turn confirms it is met. The second is a dead end, where that model judges the condition impossible to satisfy. The third is a turn that fails on an error you have to fix yourself. You can also end an active goal by hand before any of those happen:

```text
/goal clear
```